**Finding out what each role grants for a Connector**

To see what every RBAC Role in an organization grants for one particular Connector, a client of the beta Claude API calls List Connector RBAC Roles:

```
GET /v1/organizations/connectors/{connector_id}/rbac_roles
```

Dropping the last path segment gives Get Connector, `GET /v1/organizations/connectors/{connector_id}`, which fetches that Connector by its ID. For the organization's Connectors as a set, ordered so that the latest addition leads, the endpoint is List Connectors at `GET /v1/organizations/connectors`.